**Q: I assumed the self-hosted Claude Managed Agents server scrubs tokens out of MCP tool results before saving them. Is that right?**

That assumption isn't safe. An MCP server can write an access token into an answer, such as a tool result, and your self-hosted Managed Agents server doesn't always remove it.

A token that stays in an answer becomes part of the session history, which is the session's transcript. From there it reaches your inference provider (the service that answers the server's model calls), the workers that run the agent's shell and file tools, your database, and that database's backups. Anyone who can read the session can see the token too.